No paid subscription is needed to hold a temporary conversation with Claude that stays out of chat history and out of Claude's memory. Six plans offer this option: Free, Pro, Max, Ultra, Team, and Enterprise. In other words, every Claude user has access to it. The feature goes by the name incognito chats.